A public library's book-recommendation assistant runs each turn as a separate short job that reads the chat from a database and exits. Uploading the entire chat every time is wasteful, but no object in memory survives from one job to the next.

Message threads (beta) on the Claude API still fit. A thread keeps the conversation on the server for a short time. The SDK's thread helper holds its copy only in memory, but the helper is optional: the `thread` field can be set directly from cURL, the CLI or an ordinary SDK request, with the `message-threads-2026-08-12` beta header on each one.

The first turn sends the full conversation with:

```json
"thread": {"type": "create"}
```

Later turns send only new messages with:

```json
"thread": {"type": "continue", "previous_message_id": "<previous id>"}
```

Each job saves the newest response `id` beside the full chat. A 404 `thread_not_found` means replaying that chat in a new create request.